**`--on-work` scripts receive the secret on standard input**

The `--on-work` flag makes `ant beta:worker poll` call your script once per claimed work item in self-hosted Claude Managed Agents (beta). The item arrives as JSON on standard input, and its `secret` field holds the credential Anthropic issued for that session. Your script extracts it, here with `jq`, which the poller host must have:

```bash
ANTHROPIC_WORK_SECRET="$(jq -r '.secret // empty')"
export ANTHROPIC_WORK_SECRET
```

The script then sets `ANTHROPIC_WORK_SECRET` in the environment of the sandbox serving that session, and in no other sandbox. Never log the value.